**Retiring a hand-kept spreadsheet of models**

A platform engineer keeps a spreadsheet of Claude models and what each supports, and copies it into the model picker of her internal Go portal. It keeps going stale.

The `/v1/models` endpoint, read through the Anthropic Go SDK, can supply much of this. Version 1.79.0 (2026-10-07) added lifecycle stage fields and a lifecycle stage filter to `/v1/models`, and added `line` to model objects. It also extended model capabilities, the part of a model's data that reports what it supports, with web search support, code execution support and `disabled` among the thinking types. Version 1.82.0 (2026-10-15) added `between_tools` to those thinking types.

On 1.82.0 or later, her portal can filter the list by lifecycle stage, read `line` from each model, and check capabilities before it offers web search, code execution, or the `disabled` or `between_tools` thinking type.